A birdwatching app lets users paste a link to a photo or a field-guide PDF, and the developer's plan is to pass that link straight to Claude. Plan B is to upload each file once and refer to it in later requests. The app runs on Claude Models on Google Cloud (Google managed), where both plans hit an unsupported feature.

Passing a link relies on URL sources for images and documents. Uploading files for reuse relies on the Files API. Neither input source is supported on this offering, so the design can't depend on either one.

Whatever the app sends in a request also has to respect Agent Platform's 30 MB payload limit, which large documents or many images might reach before the token limit does.